The owner of a small catering business keeps her books in Digits and already uses Claude for everyday writing. Whenever a money question comes up, she copies figures out of her accounts and pastes them into the conversation, and the numbers are out of date by the next morning. She would like Claude to work from current figures.

Digits, a listing in the Claude plugin marketplace at claude.com/marketplace/plugins/digits, addresses this. Its one-line description reads "Track and analyze your finances with Digits". The listing says that the plugin turns a user's Digits financials into a live data feed for Claude, which suits her because her problem is stale, hand-copied numbers.

To set it up, she opens the Digits page in the marketplace and selects the "Add to Claude" link, which opens in a new tab.